An unfamiliar verb in an Anthropic record stops a museum network's import job, whose home-made numbering covers only the verbs that its developer had seen.

Anthropic defines the numbers, including a fallback, in its mapping from the Compliance API's `org_security_control_attestation_updated` Security posture activity to the Open Cybersecurity Schema Framework (OCSF 1.6.0, an open security event schema). The activity's `action` says what happened to the attestation, a person's statement about a control.

```python
ACTIONS = {
    "attested": (1, 300401),   # Create
    "changed": (3, 300403),    # Update
    "renewed": (3, 300403),    # Update
    "cleared": (4, 300404),    # Delete
    "lapsed": (11, 300411),    # Deactivate
}
action = activity["action"]
event["activity_id"], event["type_uid"] = ACTIONS.get(action, (99, 300499))
if event["activity_id"] == 99:
    event["activity_name"] = action
```

In this Python, each pair is `activity_id` and `type_uid`. Any other `action` value becomes `99` (Other) with `type_uid` `300499`, and `activity_name` is set to the `action` value, so the import continues.